The Claude Console suits a person who is building an application or integration on Claude models, because it is the developer platform where API keys are provided. A paid Claude plan suits a person who wants a better chat experience on the web, desktop, or mobile, with features like more usage and priority access during high-traffic periods. The two are separate products, and Claude API usage is billed apart from a paid plan.